**I assumed the bad debt provision in Anthropic's financial-statements skill was based purely on historical loss rates. Is that the whole basis?**

That is only half of it. The skill, part of the finance plugin in the knowledge-work-plugins GitHub repository, says the bad debt provision adjusts the allowance for credit losses based on aging analysis and historical loss rates, so both inputs apply. The allowance matters for presentation too, since the skill's balance sheet notes show accounts receivable net of it. The bad debt provision is the fourth of eight common period-end adjustments. Next comes inventory adjustments, which record write-downs for inventory that is obsolete, slow-moving or impaired.